**Q: A community skill is misbehaving. Switch it off or delete it?**

Anthropic's Legal Builder Hub plugin (claude-for-legal repository) gives you both options:

```
/legal-builder-hub:disable [skill]
/legal-builder-hub:uninstall [skill]
```

`disable` quiets the installed skill without removing its files, so you can re-enable it later. `uninstall` removes it entirely. Both commands work only on community skills that were installed through the hub, and they refuse to touch first-party plugin skills. The detailed uninstall, disable and re-enable workflows that these two commands follow are kept in a reference skill called `skill-manager`.